**How do I get Claude to nudge me after a certain amount of use each day?**

Set a break reminder, which is in beta on Free, Pro, Max, and Ultra plans. In Claude on the web or Claude Desktop:

1. Go to Settings > Wellbeing. In the older Settings layout, go to Settings > Time and focus.
2. Under Break reminders, use the dropdowns to choose how much daily time with Claude should pass before the nudge appears.

Claude shows the reminder when you reach the amount you picked. The setting applies across the web, Claude Desktop, and Claude Mobile. It is not a hard lock, so you can keep working after it appears.